**A snippet that is too new for a podcast tool**

The maintainer of a podcast show-notes generator wants Claude to work through a long transcript before summarizing it. She pastes in a setting from a colleague's recent project, `thinking: {"type": "adaptive"}`, but her tool still calls a Claude 4.5 model. The Claude API answers with a 400 `invalid_request_error`:

```text
adaptive thinking is not supported on this model
```

Claude 4.5 and earlier models support only extended thinking, the mode that is turned on with the `"enabled"` type and a `budget_tokens` value. To get reasoning from these models, she sends this form, with her chosen number in place of `N`:

```text
thinking: {"type": "enabled", "budget_tokens": N}
```

The setting is tied to the model generation. Claude 4.7 and later models reject `"enabled"`, so she will need adaptive thinking again if she upgrades to one of them.